# Troubleshooting: the MCP Inspector shows `Not acknowledged` on a subscription

**Applies to:** the MCP Inspector on a modern-era connection, meaning MCP as of the 2026-07-28 revision. Legacy subscriptions have no status badge.

**Symptom.** After you click **Subscribe** on a resource, the badge in the Subscriptions header reads `Not acknowledged` instead of `Listening`.

**Cause.** A modern **Subscribe** does not send `resources/subscribe`. It sends `subscriptions/listen`, whose filter contains `resourceSubscriptions` and the applicable `*ListChanged` opt-ins, `resourcesListChanged` being one of them. Confirmation comes only from the notification `notifications/subscriptions/acknowledged`. When a server replies to the listen with a plain result and that notification never arrives, the Inspector displays `Not acknowledged`.

**Waiting will not help.** The Inspector makes no further attempt in this state. Look at how your server handles `subscriptions/listen` and whether it sends the acknowledgement.

**Telling it apart from other states.** The badge exists because a modern subscription is a stream that stays open, not a flag on the session. A healthy subscription goes from `Connecting...` to `Listening`. `Reconnecting...` means the stream dropped and the Inspector is re-sending `subscriptions/listen`. `Stream ended` means the closure is final.

**Reproducing it on a known server.** After cloning the Inspector repository and building its test servers, run this from the repo root:

```bash
node test-servers/build/server-composable.js --config test-servers/configs/subscriptions-never-acknowledged-http.json
```

1. Add the URL that the server prints on stderr, with Protocol Era set to `modern`.
2. Subscribe to one resource. This server acknowledges the first subscription, so the failure does not appear yet.
3. Subscribe to a second resource. Every listen after the first is refused, and the badge changes to `Not acknowledged`.